# Review comments on a Java observability plan for Managed Agents

**Proposal under review.** A Java service sends events to Managed Agents sessions on the Claude API. The author plans to turn on OpenTelemetry tracing in the Anthropic Java SDK and expects it to produce three dashboards: outgoing calls, model requests made by the agent, and tool executions.

**Comment 1: outgoing calls. Approved.** SDK tracing means that the Anthropic SDK emits spans (timed records of single operations) inside your application, and your OpenTelemetry exporter ships them. With Managed Agents, those spans describe the requests that your own code makes. Each event that the Java service sends to a session is such a request, so this dashboard has its data.

**Comment 2: model requests. Changes requested.** The agent's model requests happen within the session, and the Java process doesn't send them. The session and the agent's work in it belong to API tracing, which provides observability into the Claude API itself. Add a task to set up API tracing, and feed this dashboard from API spans.

**Comment 3: tool executions. Changes requested.** Split this dashboard by who runs the tool:

- A tool that the API runs is recorded by API tracing, whatever language the client uses.
- A tool that an SDK's session tool runner runs gets an SDK span in Python, TypeScript, and Go. Java isn't among those three languages, so the plan can't count on such spans from this service.

If spans for client-run tools are a requirement, consider moving the component that runs those tools to the Python, TypeScript, or Go SDK, which trace both the requests and each tool that the session tool runner executes.

**Comment 4: duplicates.** Once both kinds of tracing are on, a request's SDK span and API span share a name. Filter on span kind or `service.name` so that the dashboards don't count a request twice.